**When I edit a draft that the Small Business plugin wrote, what is supposed to happen to that feedback?**

Anthropic's Small Business plugin treats each owner edit as a signal. Its `voice-profile.md` file tells Claude to ask what the change was about and record it, so that a correction made once never has to be made twice. The record is appended to the profile's Updated line instead of overwriting it, which keeps the reasoning visible. The file's example, for a sample owner named Ray, reads:

```
Updated: 2026-08-14 — cut "Just following up" from follow-ups. Ray: "sounds
         like I'm nagging." Replaced with a specific reason each time.
```

The entry notes the date, the change and the owner's reason.